A solo game developer, Ravi, is adding an AI coding step to his repository's automation. He has no cloud platform in the picture and wants to know what happens if he picks no provider at all, and which credential he has to supply.

In the Claude Code base action, the GitHub Action in anthropics/claude-code-action that runs Claude Code within GitHub workflows, the Anthropic API is the default provider. It requires an API key, and the key is passed through this input:

```
anthropic_api_key
```

Because the Anthropic API is the default, Ravi leaves out the settings for the other two providers, `use_bedrock: true` for AWS Bedrock and `use_vertex: true` for Google Vertex AI. The key is still required, so supplying `anthropic_api_key` is the one authentication step he needs.